**Decision guide: Choosing a first retail AI pilot by risk and payoff**

Anthropic's Enterprise AI Transformation Guide for Retail gives, for each pilot it recommends, reasons that the pilot builds operational confidence and the value it is expected to bring. The benefits below are the guide's claims.

**If avoiding customer-facing risk comes first,** look at back-office work. The guide says the fastest return on investment often comes from "unglamorous" workflows such as demand forecasting, vendor management, compliance documentation and inventory optimization, which save measurable amounts and build executive support ahead of more visible projects.

**If stockouts and excess inventory are the problem,** consider demand forecasting. AI augments existing forecasting processes instead of replacing them, its recommendations can be validated against historical performance, and one category or region is enough to start. Expected gains are fewer stockouts and markdowns, better accuracy, higher full-price sell-through with better margins, and category managers freed for strategic assortment decisions.

**If routine calls and seasonal peaks strain the service team,** consider AI customer service. It answers informational queries without touching transactions, inventory or pricing systems, and customers choose to engage with it rather than having channels replaced. Expected gains are lower routine call volume, instant responses 24/7, representatives concentrating on complex, high-value interactions, and capacity for Black Friday and holiday peaks without temporary headcount.

**If catalog writing slows launches,** consider content generation. Nothing goes live without approval, quality can be A/B tested (compared in a split test) against human baselines, and low-stakes categories can come before hero products or brand campaigns. Expected gains are faster descriptions in a consistent brand voice across thousands of SKUs (stock-keeping units), creative staff moving to strategic campaigns, and quicker time-to-market.